A Python backend for a real-estate site uses Claude Managed Agents to draft property listings. To make the page feel responsive, the developer waits for the finished text and then reveals it word by word on a timer. The initial wait is still there.

Live previews remove the need for that imitation, since they deliver the text while the model is still generating it. In the Python SDK they are enabled by passing `event_deltas` when the session's event stream is opened:

```python
stream = client.beta.sessions.events.stream(
    session_id=session.id,
    event_deltas=["agent.message"],
)
```

On this connection, an `event_start` announces each upcoming `agent.message`, and `event_delta` events follow with pieces of its text. The complete, buffered `agent.message` still arrives once the model request finishes, and that event is the version of the listing to keep.